To see a shopping agent and a merchant agent working from the same catalog when the products depend on dates, look at the travel vertical of anthropics/commerce-agents, Anthropic's GitHub repository. Stays, flights and experiences share one date-bound catalog there, all of it mock data for a fictional company. The demo lives under `examples/travel/` and is called ACME Travel.